The 30-day rolling basis is the minimum logging window that Anthropic recommends for Claude activity on Amazon Bedrock. Thirty days is a floor, expressed as "at least", so a longer window also fits the recommendation. The logs serve two purposes: understanding your own activity and investigating any potential misuse. Bedrock's invocation logging service can record the prompts and completions involved.